Forty hotels run guest-concierge chatbots built with one vendor's toolkit, and every chat reaches the Claude API under that vendor's organization. The on-call engineer listing failure scenarios adds a new one: a single hotel account gets misused, and all forty bots pay for it.

The scenario is real. Anthropic runs automated safety classifiers over API traffic, and when end customers share one organization without further separation, one of them can trigger an enforcement action against the entire organization.

Claude Platform user profiles address this risk. The vendor creates one profile per hotel through `POST /v1/user_profiles` and sends the returned `uprof_` ID on each request made for that hotel. A safety restriction or ban can then apply to the offending hotel's profile instead of the organization. When the action lands on that profile, requests from the other thirty-nine hotels are unaffected.